**Q: Am I right that the RingCentral plugin for Claude can find a coworker even when I only have their department or phone number, not their name?**

That's correct. The plugin's colleague-lookup skill accepts four kinds of search: name, department, job title or phone number. A number or a job title is therefore as valid a starting point as a name.

The skill looks in two places. One is the company directory, and the other is the personal contacts of the authenticated RingEX Phone user, meaning the person signed in. When a search turns up more than one match, as could happen if two people share a first name or a job title, colleague-lookup disambiguates between them.